Claude for Work is the name for an account on the Team plan or the Enterprise plan. A commercial customer creates the account, and Anthropic's Commercial Terms of Service apply to it. Those terms make the customer the "Controller" of the data that the account's Users submit. Claude for Work is one of Anthropic's commercial products, alongside the Anthropic API, and it is distinct from the consumer plans Claude Free, Pro and Max.